**One skill, many AI platforms**

A skill written once should run on Claude and on other AI platforms alike: that is the belief Anthropic stated on December 18, 2025, comparing skills to MCP as something that ought to move freely between tools and platforms. (A skill teaches Claude a repeatable workflow.) Acting on this view, and after what it described as collaboration with members of the ecosystem, Anthropic released an open standard that day under the name Agent Skills.